**A skill with an Excel file or archive won't save on an older version**

When one device refuses to save a skill that bundles an Excel file, a database, a compiled program, or an archive, while another device accepts it, compare the app versions. Claude Desktop on third-party (3P) only began saving skills with this kind of content in 20.3155.0. Prior to that release, skill scanning being on means that a skill containing files the scan can't open, including Word and PowerPoint files, isn't saved.